**Questions and Answers: Claude and JPMorganChase's Business-Side Staff**

*Was Claude used at JPMorganChase for work other than writing code?*
Yes, according to Anthropic's article of November 9, 2026, which said that knowledge work was already underway. The article observed that research, requirements, design and planning all happen outside the code and make up much of the product development lifecycle.

*How did Asset & Wealth Management organize its people?*
As of that date, the business was forming small, empowered teams. They placed the people "with the deepest business insight and the boldest ideas" alongside the firm's technology and product experts.

*What did those teams help to produce?*
Anthropic said the arrangement was helping the business to build and deliver customized client investment solutions at scale more easily.

*Was anything announced for financial advisors?*
A connector was announced in the month before the article. It brings 55ip's ActiveTax Technology® into Claude for Financial Advisors.

*Who announced the connector?*
J.P. Morgan Asset Management made the announcement. The technology that the connector carries is 55ip's, and the product that receives it is Claude for Financial Advisors.

*What does an advisor get from it?*
By Anthropic's description, it puts tax-aware portfolio transition analysis into advisors' daily work.